Tomasz tests software on a Windows PC. A colleague with a Mac showed him Claude opening a local Electron app from the terminal and clicking through its signup screens, and he wants the same on his machine. He runs `/mcp` in the Claude Code CLI and finds no entry for it.

What his colleague showed is computer use, which lets Claude open apps, click, type and see the screen. In the Claude Code CLI it is macOS only, requiring macOS 14 or later, so the `computer-use` server doesn't appear on Windows. The route for Tomasz is computer use in the Desktop app, which supports both macOS and Windows. There he turns it on with a toggle in Settings rather than enabling a server in `/mcp`.